No dependency should leave an open source license review without a classification, and that includes transitive dependencies (the ones brought in indirectly by other packages) where they are available. A package whose license is unknown must be flagged rather than assumed to be permissive. These two requirements are among the quality checks that Claude is told to complete before delivery under `/ip-legal:oss-review`, the license compliance skill in the ip-legal plugin of Anthropic's claude-for-legal repository.